**"Yes, and don't ask again" in Claude Code**

"Yes, and don't ask again" is an option on Claude Code permission prompts. Picking it saves an `allow` rule to your local settings file, `.claude/settings.local.json`, which affects only you in that one project. The saved rule has a limit: it doesn't outrank an `ask` rule that comes from a project file or from a managed file deployed by your organization. If such an `ask` rule covers the tool, Claude Code keeps prompting you for it.